**The Encryption key setting of a Claude Platform workspace**

**Encryption key** is the workspace setting that attaches a customer-managed encryption key (CMEK) on Claude Platform. Select the workspace from the dropdown at the top of the Claude Console's Data retention page, choose the key under **Encryption key**, and click **Save**. Next, tick the checkbox confirming that you have read the CMEK documentation and click **Confirm**. The Console responds with **Workspace settings updated.** After the key takes effect, Anthropic's calls to it appear in your cloud provider's audit log.